**Support conversation: the Security posture row is missing**

**Admin:** I want a colleague to attest on the Security posture page in claude.ai without becoming an Owner. Where do I set that?

**Support:** Go to the Roles settings page at claude.ai/admin-settings/roles, under **Organization settings**. Custom roles are created there and assigned to groups. On the role's **Admin permissions** tab, set the **Security posture** row to **Can manage**. A member with role type **Custom** can then attest but cannot turn the page off.

**Admin:** I see an **Owner access** row on that tab. I can't find **Can manage** for the page.

**Support:** **Can view** and **Can manage** are settings inside the **Security posture** row, not rows themselves. If the row is absent, check your plan. It isn't offered to organizations on a HIPAA-ready Enterprise plan.

**Admin:** So who can reach the page when the row doesn't exist?

**Support:** Three roles only: **Owner**, **Primary owner**, and a custom role with **Owner access**.

**Admin:** Then **Owner access** would let my colleague attest?

**Support:** It would, but it gives the full set on this page: seeing it, attesting, clearing attestations, and turning it off and on. The narrower arrangement you described depends on the **Security posture** row.

**Admin:** One more thing. I'm an Owner, and the page refused to save my attestation yesterday. Is my role misconfigured?

**Support:** A refusal doesn't have to point to your role. The page can refuse a save because of the attestation's comment, and those refusals ignore role, so Owners get them too. Granting more access won't lift that kind of refusal; look at the comment.